An error after trying to log out of the Claude Code VS Code extension while no Claude view is open means the attempt failed and the account may still be signed in. Setups that use a process wrapper get a notice stating where the operation ran. Both behaviors date from December 3, 2026, when version 2.1.335 changed sign-out.